**Archiving a vault credential instead of deleting it**

The beta Claude API for vaults treats archiving a credential and deleting a credential as two different operations, each with its own endpoint. A client that means to archive does not use the `DELETE` method. It sends a `POST` request to a URL that holds the vault's ID and the credential's ID and ends in `archive`. That operation is named Archive a Credential:

```
POST /v1/vaults/{vault_id}/credentials/{credential_id}/archive
```